**Q: Search pages now mix AI-written text, regular snippets and all sorts of links, and I lose track of what is what. Does the AI Search & SERP plugin have something that sorts these out?**

Sorting them is the purpose of ai-search-surface-inventory, a skill in the AI Search & SERP plugin by Automations.app (SERP stands for search engine results page). The Claude marketplace listing says it classifies AI search and answer surfaces and distinguishes five kinds: generated answers, ordinary snippets, cited sources, linked references and conversational follow-ups. Cited sources and linked references are therefore separate categories, as are generated answers and ordinary snippets.